`BetaClaudeTagSettingSources` is an object in the beta Claude Tag API that gives, for each setting, the settings level that its value in `settings` comes from. Without `include_inherited`, its members follow two rules. A setting that the Slack channel or workspace stores has a source naming that channel or workspace itself. A setting that it does not store has null, with one exception: `instructions` has an empty list instead.